**Dependency rules for Go, Java and C# builds**

Teams calling Claude Models on Google Cloud (Anthropic managed), the Anthropic-operated Claude API reached through a Google Cloud project, meet different versioning rules in each compiled language. One rule is shared: these clients are in beta, and the latest SDK release is the one to use. Upgrading deserves a test run, because the newest major versions send API version `2026-10-21`, under which some requests from older code are rejected.

**Go: one module path throughout.** The current path ends in `/v2`:

```bash
go get github.com/anthropics/anthropic-sdk-go/v2
```

```go
import "github.com/anthropics/anthropic-sdk-go/v2/googlecloud"

client, err := googlecloud.NewClient(ctx, googlecloud.ClientConfig{})
```

The constructor hands back a `*googlecloud.Client` together with an error. A project that has stayed on the bare path fetches `github.com/anthropics/anthropic-sdk-go`, needs v1.83.0 or later, and imports `github.com/anthropics/anthropic-sdk-go/googlecloud`. A build in which some imports have `/v2` and others lack it fails to compile.

**Java: two artifacts, one version.** Declare `com.anthropic:anthropic-java` and `com.anthropic:anthropic-java-google-cloud`, and keep both on the same, latest version. The ordinary client builder receives a Google Cloud backend, which comes from the package `com.anthropic.googlecloud.backends`:

```java
AnthropicOkHttpClient.builder().backend(GoogleCloudBackend.fromEnv()).build()
```

**C#: one install command.**

```bash
dotnet add package Anthropic.GoogleCloud
```

```csharp
using Anthropic.GoogleCloud;

var client = new AnthropicGoogleCloudClient();
```

A review of dependency updates should therefore look for mixed import paths in Go and mismatched artifact versions in Java.